A logistics company runs its software on AWS, and its head of engineering wants her team to build with Claude. She would rather not set up separate logins and a separate bill for it, and she wants the spending to count toward what the company has already committed to.

The Claude Platform on AWS addresses this situation. On May 11, 2026, Anthropic announced that it was generally available, describing it as a new way for AWS customers to access the full set of Claude Platform features. It comes with AWS authentication, AWS billing and commitment retirement, which means that the bill retires against a customer's existing commitments. To get started, Anthropic points customers to the Claude Platform on AWS itself or to its documentation.